A regional operations manager spends most of her week travelling between warehouses. She would like to delegate reporting work without being at her desk, and she refuses to let anything reach her team before she has read it.

According to Anthropic's Claude product overview page, both wishes are covered. The page says users can "Hand off tasks on the go or on a schedule, steer from anywhere, and edit anything before it goes out." A one-off job can be handed over while she travels, and a repeating job can be put on a schedule. She can redirect the work from wherever she is and change the result before it is sent.

The page also points to connectors for the tools a person already uses, and invites users to browse them. Its demos show tools such as Slack, Gmail and Microsoft Excel.